A rider texts a bike-share support line about a jammed dock, the API call errors out, and the rider's following text gets a reply that ignores the dock entirely. The service is written in Ruby on `claude-haiku-5-5`.

It relies on the SDK thread helper for message threads (beta, header `message-threads-2026-08-12`), which maintains the conversation between turns. When a call to the helper fails before a response starts, for example with an API error, the helper drops the messages given to that call. The service must hold on to the rider's text until the call succeeds and pass it to `send_message` again after such a failure.

Calling `send_message()` with no messages serves other cases: resuming a `pause_turn` response or resending a turn whose stream dropped partway. After an early failure, the messages themselves have to be supplied again.